`stop_reason` is the first field to check in a Claude Sonnet 5.6 response that uses structured outputs or strict tool use. Use a JSON output only when the value is `end_turn`, and run tool calls only when it is `tool_use`. Take the JSON from the last `text` block, since an earlier one can contain unfinished JSON. Look values up by key, because the fields might not arrive in your schema's order.